**Can I control how soon people must restart after I change a setting?**

*When I change configuration in Claude for Government, I'd like to decide how much time members get to finish their work before the desktop app makes them restart. Is there an option for that?*

Use "Restart deadline for configuration changes" under Config > Compliance and telemetry. Claude for Government release 2026.08.28.1 added it. The setting determines how long members can keep working after a settings change before Claude Desktop requires the restart that applies the change. It takes effect on Claude Desktop 1.40609.0 or later, so confirm that members are on such a version before you rely on the deadline.